**Does the free seat leave anything out?**

A new graduate student in a computational chemistry lab writes simulation scripts all day. She has been given one of the lab's no-cost seats and assumes that the coding tool is reserved for colleagues whose seats cost money.

Her lab is on the Claude Team plan for scientists, the discounted Team subscription for verified academic and non-profit research groups. On this plan every seat, Standard or Premium, includes everything in Claude Team: Claude Science, Claude Code, Claude Cowork, central billing and administration, and single sign-on (SSO). Her Standard seat therefore covers Claude Code.

What Premium seats add is capacity: five times more usage and higher limits for long-running analyses. One product needs a setup step for the group, since an Owner or Primary Owner has to turn on Claude Science in Organization settings > Claude Science.